During a long refactoring afternoon, Kwame adjusted a preference in Claude Code and saw it take effect. The next day the old behavior was back, and he thought he had imagined the whole thing. Scrolling through yesterday's terminal, he found this line, with a file path in place of `<path>`:

```
Make this change again later: <path> could not be updated, so it applies to this session only
```

This Claude Code configuration warning explains what happened. Claude Code applied the change to the running session but could not update the file named in the message, so the change lasted only as long as that session did. Kwame has to make the change a second time later on. The path in the warning shows him which file failed to update.